**Q: Our team runs Claude Code from a shared network drive. Mid-session it quit, and the shell printed only `Bus error`. What happened, and how do we stop it recurring?**

One cause of `Bus error` in a running Claude Code session is that Claude Code could no longer read its own executable file from disk. That can happen when the file is truncated, or deleted on network storage, while the session is running.

To keep working now, start a new session. For prevention, since your installation lives on network storage, follow Claude Code's "Install on network storage" procedure. Its purpose is to keep upgrades from removing a binary that running sessions still need. An unreadable executable is only one possible cause of this message, but your setup makes it worth checking.